**Selector Reasoning in the "Basic workflows" Routing Example**

The selector in the Claude Cookbook's "Basic workflows" routing example (published December 19, 2024) is the first LLM call, which explains its reasoning and then names a support team. For the ticket asking how to bulk export project data to Excel, its recorded analysis pointed to the keywords "export," "data" and "bulk export," plus the user's reference to the documentation. From those signals it called the ticket a how-to question that required technical knowledge to answer, ruled out billing, account and general product inquiry, and selected "technical."